The proposal-builder skill in Anthropic's Small Business plugin sets proposal length by situation. Most small-business proposals should run two to four pages. A repeat customer for routine work can take one page. A response to an RFP (request for proposal) goes as long as the RFP requires; the skill's reasons are that compliance beats brevity there and that page limits are usually mandated anyway.